**What the no-change control must repeat when a build is stochastic**

The no-change control, a run without the candidate edit that is scored beside a candidate in eval hill-climbing, has an extra requirement in one setup. If a stochastic build, meaning a generation step whose output varies from run to run, lies between the lever being changed in the Claude-powered app and the score, the control has to execute that build again. Running only the scorer on an artifact built earlier is not enough, because it leaves the build's own variance unmeasured.